Camille's document review tool needs a title and section headings, and she is unsure how large they should be to sit comfortably in Claude. The tool is an MCP App, an interactive interface shown within the conversation, so the host client passes it heading tokens as CSS custom properties.

Sizes follow the pattern `font-heading-<size>-size`, and line heights follow `font-heading-<size>-line-height`:

| `<size>` | Size | Line height |
| :- | :- | :- |
| `xs` | `12px` | `1.4` |
| `sm` | `14px` | `1.4` |
| `md` | `16px` | `1.4` |
| `lg` | `20px` | `1.25` |
| `xl` | `24px` | `1.25` |
| `2xl` | `28px` | `1.1` |
| `3xl` | `36px` | `1` |

Camille picks a step and uses both of its tokens:

```css
.title {
  font-size: var(--font-heading-xl-size);
  line-height: var(--font-heading-xl-line-height);
}
```

Although seven heading sizes exist, MCP Apps should stick to a three-level size scale of heading, body, and caption.